**Architecture review minutes: refusals across three services**

*Agenda.* Decide how each service built on Claude Platform recovers when a safety classifier declines a request.

*Background presented.* Server-side fallback is a beta option in which the API passes a declined request to a fallback model during the same call, provided the refusal's category is not excluded. The caller makes one round trip and maintains no retry logic. It is enabled with the `fallbacks` field and the `server-side-fallback-2026-07-01` beta.

*Constraints recorded.*

- It exists only on the Messages API.
- Its platforms are the Claude API and Claude Models on Google Cloud (Anthropic managed), in beta on both.
- The supported models are `claude-fable-5-2`, `claude-mythos-5-2`, `claude-fable-5-1`, `claude-mythos-5-1`, `claude-fable-5`, `claude-opus-5-6`, `claude-opus-5-5`, `claude-opus-5`, `claude-sonnet-5-6` and `claude-sonnet-5-5`.

*Item 1: search gateway.* It calls the Messages API over plain HTTP on `claude-sonnet-5-6`, without an SDK. Decision: server-side fallback, which suits HTTP callers and gives an answer from a single request.

*Item 2: tutoring app.* After a refusal it must select the next model from its own routing rules. Decision: the app retries the refused request on another model itself, since the choice depends on application logic.

*Item 3: research agent.* It runs on Managed Agents. Decision: server-side fallback is unavailable there, so the owning team will handle the refused turn another way.

*Question from the floor.* What should a future service do if its model or platform is missing from the lists above? Answer: use client-side fallback, where the SDK performs the retry. That option is also the one to take whenever a team prefers the SDK to retry. A request cannot combine `fallbacks` with the client-side fallback middleware.